**Q: Which package formats do I need for Claude Desktop on third-party (3P) on Windows and Linux? I remember an .exe.**

For this setup, the standard app in third-party inference mode, Windows uses an `.msix` package. It comes in x64 and arm64 builds, and both support per-machine provisioning for enterprise deployment:

```
https://claude.ai/api/desktop/win32/x64/msix/latest/redirect
https://claude.ai/api/desktop/win32/arm64/msix/latest/redirect
```

Installing the `.msix` requires administrator rights. The legacy `.exe` install you remember leaves out Claude's virtual machine, so Claude can't run shell commands in its tasks, and before Claude Desktop 20.10192.0 it can't run tasks at all. On Linux, which is in beta, the installer is a `.deb` that you install with `apt` from Anthropic's repository.